The `contact-center/ios` skill, which covers the Zoom Contact Center SDK for iOS within the partner-built Zoom plugin for Claude, names two "Common Chains", meaning links to other skills in the same plugin. For Contact Center apps in the Zoom client, it points to the `zoom-apps-sdk` skill at `../../zoom-apps-sdk/SKILL.md`. For OAuth and identity, it points to the `oauth` skill at `../../oauth/SKILL.md`.